A team that wants Claude to work through its checklist, its variance analysis method, or its meeting-note format identically on every run can write that process down as a reusable package. Claude then follows the same steps each time the task comes up. A compliance checklist or a set of brand guidelines for presentations can be handled this way too. Such a package, built by an individual user or by their organization for domain-specific work, is called a custom Skill.